A timing run, in Claude API latency optimization, sends real requests to the live API to measure how long a change makes a task take. Those requests are billed, so the measurement costs money. Its expected cost can be worked out before anything runs: take token counts from the application's logs, or from its code, and apply the current Claude API pricing to them. A figure labeled "estimated" is acceptable as a first answer.